`type: "wag"` marks a Claude Managed Agents vault credential as a workload authorization grant credential (Claude API beta, by request). It requires `mcp_server_url`, the `https` URL of the MCP server as declared on the agent. The optional `aud_tenant` identifies your account on the authorization server; set it if the server requires one, typically when you have several accounts there. `mcp_server_url`, `scope` and `aud_tenant` are immutable, and changing one means replacing the credential.

```json
{"type": "wag", "mcp_server_url": "https://mcp.example.com/mcp", "aud_tenant": "acme-prod"}
```